Members of a Claude Enterprise organization cannot be served a plugin version that its content scan has blocked. A release pipeline that promotes versions through the Plugins API should be ready for this outcome and can select a different version in response. The condition is recognizable by HTTP status `400` together with the value `scan_failed` in `error.details.error_code`.